**`allowed_hosts` in `"limited"` credential networking**

`allowed_hosts` lists the destination hosts of the outbound requests that an `environment_variable` vault credential's secret is substituted into. It belongs to a `networking` object of type `"limited"` in the Claude API's beta endpoint `POST /v1/vaults/{vault_id}/credentials`. The array takes up to 16 entries, each a bare hostname, an IPv4 address or a `*.` wildcard. URLs, ports, paths and IPv6 addresses aren't accepted.

```json
{
  "networking": {
    "type": "limited",
    "allowed_hosts": ["api.example.com", "192.0.2.1", "*.example.com"]
  }
}
```